For the security of an organization's data, the recommended rollout of Claude's browser extension begins with fewer permitted sites and widens gradually as the owner grows comfortable with the extension's behavior. On Team and Enterprise plans, the control for this is the allowlist in the Claude in Chrome admin settings, where owners specify the sites Claude may access.